**Q:** People keep re-enabling Claude in Slack channels by hand, and our nightly config job keeps reverting it. Is there a lock that blocks them but not the job?

**A:** Yes, it's Claude Tag read-only mode, and an organization owner turns it on. It stops people from turning Claude on by hand in Slack channels. It doesn't block API requests, so a job that uses the Claude Tag API (beta, Claude Enterprise organizations only) keeps working.

For a sync from version control like yours, read-only mode stops most manual changes between runs. That isn't every manual change, so the job should still compare each channel's stored values with your configuration. If the owner later needs to turn off the **Enable Claude Tag in Slack** default, read-only mode is turned off first.